`count_tokens` is the Claude API Rust SDK (beta) method for counting tokens, and it is reached through `client.messages()`. It takes a `MessageCountTokensParams`, which can be derived from the `MessageCreateParams` value (`params`) you already built for a message request:

```rust
client.messages().count_tokens(MessageCountTokensParams::from(&params))
```

The `from` conversion takes a reference to the existing params.